A full disk or an exhausted quota can halt the install step of a Claude Desktop SSH remote session on either side of the connection. The shortage is on the user's own device when the message under **View details** opens with `Couldn't prepare the deploy locally`. Otherwise, the place to clear is the home directory of the SSH user on the remote host. The bracketed codes for this condition are `[ENOSPC]` and `[EDQUOT]`.